**I've reviewed plenty of bot-generated PRs that were a bare diff with zero context. Does Claude's automated debugging workflow explain its changes?**

It does. In the automated debugging workflow, where a daily GitHub Action has Claude fix errors from production logs, each fix comes with a detailed explanation of what went wrong and how it was resolved. The example pull request in the Claude with Amazon Bedrock course is organized into "Error", "Root Cause" and "Fix Implemented" sections, and it gives the corrected model ID in `lib/ai/providers.ts`. A reviewer can read that reasoning while verifying the fix before merging.